**Knowing when a Managed Agents turn has really finished**

A loop that stops at the first sign of idleness in a Claude Managed Agents session can quit too early, since a session also goes idle while a custom tool call awaits a response, the situation known as `requires_action`. A finished turn and a pending tool response both arrive under one event type, so the loop has to inspect the stop reason as well. The exit signal is a `session.status_idle` event whose `stop_reason.type` equals `"end_turn"`, as this Python check on a streamed event `ev` shows.

```python
turn_finished = (
    ev.type == "session.status_idle"
    and ev.stop_reason
    and ev.stop_reason.type == "end_turn"
)
```